**Q: Advisor, opusplan, subagents, `/model`: these all look like "use a smarter model sometimes." What separates them in Claude Code?**

They differ in when the stronger model runs and what starts it.

- **Advisor tool** (deprecated, turning off in January 2027): the stronger model runs at decision points mid-task, when Claude calls it for guidance.
- **`opusplan`**: it runs during plan mode, within `opusplan` limits, once you enter plan mode. Execution then switches to Sonnet.
- **Subagent with `model` set**: it runs for the entire delegated subtask. Either Claude delegates or you invoke the subagent.
- **`/model`**: it runs from the next request onward after you switch models.

Choose by when you want a second model involved. As the advisor's replacement, Anthropic recommends picking a single strong model with `/model`.